A beekeeping-supply shop's developer has been told that special pricing was arranged for its product-question chatbot, but she has no coupon code and can't see where she would enter one.

The arrangement is a private offer, and on Claude Platform on AWS it comes up during sign-up. When she signs up on the **Claude Platform on AWS** service page, the AWS Console looks up any private offer associated with the account and prompts her to accept it in AWS Marketplace. She should accept before the chatbot sends requests, since usage incurred before acceptance can't be discounted afterward. If she wants to know what the offer contains, the shop's Anthropic account representative is the contact for its terms.